# How to check that a plugin works in Chat in Claude Desktop on 3P

A plugin can bundle several kinds of components, and Chat in Claude Desktop on third-party (3P) supports only some of them. Go through the plugin part by part.

1. **Skills.** Confirm that devices run Claude Desktop 1.44121.4 or later. Skills from organization plugins, plugin marketplaces and user-added plugins are then available in Chat, as are user-created skills, and they can be invoked as slash commands.
2. **Scripts inside skills.** A skill that runs scripts needs advanced file analysis. That feature lets Claude run code in a local sandbox against attached files and, in a conversation inside a project, against files in the project's folders.
3. **Hooks.** On version 1.52386.0 or later, hooks from those plugins run in chats as they do in tasks.
4. **Sub-agents.** Plugin sub-agents do not run in Chat, so do not plan on them for Chat users.
5. **A bundled remote MCP server.** When a marketplace plugin or a user-added plugin bundles a remote MCP server, Claude can use it in a conversation that loads the plugin. A server that requires OAuth sign-in needs the user to sign in first.
6. **Approval prompts.** Servers that you provision with `managedMcpServers` are also available in Chat, under the same tool permissions and approvals as tasks. When testing, note that a plugin's mod can skip the prompt when it calls a tool that has no policy. The built-in web search also runs without a prompt, as do some read-only tools in Claude Desktop 20.3155.0 or later.